**Updating the pinning variables**

`ANTHROPIC_DEFAULT_OPUS_MODEL`, `ANTHROPIC_DEFAULT_SONNET_MODEL`, `ANTHROPIC_DEFAULT_HAIKU_MODEL` and `ANTHROPIC_DEFAULT_FABLE_MODEL` hold the version-specific model IDs that pin a Claude Code deployment on a third-party provider such as Amazon Bedrock, Google Cloud's Agent Platform or Microsoft Foundry. They are also how upgrades happen: to move users to a new model version, update these environment variables and redeploy.